About 50% more analysis than a year before is the gain that one researcher estimated for their own work. Anthropic's customer case study "Frontier intelligence a trading firm can trust" reported the figure and described the effect as more studies, tested faster. The researcher who offered the estimate works at Jane Street, the global trading firm where Claude is deployed nearly wall-to-wall.